**Q: I've seen plenty of teacher guides that list activities the handout doesn't have. How does the `k12-lesson-differentiation` skill handle that for ELA?**

It has the Worksheet tasks row of the teacher plan's Tier Design table written last. The `k12-lesson-differentiation` skill says to read each tier's final student material top to bottom and name every printed task in order, including tier-only add-ons, the exit ticket, the "If you finish early" anchor task and the Reflect prompt. Each cell holds at most 40 words.

Three restrictions apply. Items are listed without restating their text. Nothing unprinted is named, so no "on request" supports and no planned organizer that the material dropped. One tier's cell is never copied into another's.